The next-step queue of the crm-autopilot skill in Anthropic's small-business plugin rests on the principle that every open deal needs an owner, a next action and a date. Deals missing any of the three are the ones that quietly die, according to the skill. It adds that surfacing them is most of the value in a standing run, its scheduled sweep of the CRM. Its example list looks like this:

```
No next step set — these are the ones that go quiet:
  Fairmount Commercial   USD 9,400   last activity Jul 11
  Delta Park             USD 22,000  last activity Jul 19
```